A tutoring app may want to restate its lesson instructions right after a long session is summarized, or carry the latest messages forward alongside the summary. Both require a gap between summarization and the rest of the response in which content blocks can be added. The Claude Messages API leaves no such gap by default. It opens one when the `compact_20260112` edit for threshold compaction (beta, header `compact-2026-01-12`) sets `pause_after_compaction` to `true` in place of its default value, `false`.